**Q: Is industry the main thing Legal Builder Hub uses to choose my starter pack?**

No, practice area is. In the Legal Builder Hub cold-start interview, practice area is the primary key that maps to the starter pack, the set of skills recommended for first install, and it feeds `/legal-builder-hub:related-skills-surfacer`, the command that suggests community skills.

Industry (tech, healthcare, finance, other) plays a refining role. It narrows the starter pack and filters results in `/legal-builder-hub:registry-browser`, and it feeds the surfacer too. A separate answer, the task you do most often, also goes to the surfacer, which uses it to nudge you when you're working on something the community has a skill for.